**`WorkspaceRateLimitType` (Claude API)**

`WorkspaceRateLimitType` is the rate limiter type used in the Claude API's workspace rate limits. Its values include `fast_itpmca`, `fast_otpm`, `input_tokens_per_minute` and `input_tokens_per_minute_cache_aware`, among others. The API reference summarizes it this way:

```
WorkspaceRateLimitType = "fast_itpmca" or "fast_otpm" or "input_tokens_per_minute" or 6 more
```

The last two of the four values named above both concern input tokens, and they differ in whether cache reads are counted.